Looking at usage for her travel-planning agent, a developer notices that late steps carry far more input tokens than early ones, even when the newest message is a one-line hotel lookup result. She suspects a bug in her loop.

This is how agentic tasks work on the Claude API. Each turn resends the entire growing conversation: the system prompt, the tool definitions and every prior turn. The one-line result travels with everything that came before it. In a 40-turn task, the first turn is sent 40 times.

The lever that fits is prompt caching, the first one to apply when cutting cost. The conversation still goes out in full on every turn, but the part already cached is billed at the model's cache-read rate, a small fraction of base input that differs by model.